Sign in with Claude is a beta feature for developers who build their own apps. With it, a third-party app can accept a person's Claude account in two situations: when the person first signs up for the app, and when that person comes back later to sign in. Developers configure it through an OAuth app in the Claude Console.